**Four kinds of SQL work and the skill meant for them**

Writing a query, optimizing a slow one, translating from one SQL dialect to another, and building complex analytical queries with CTEs (common table expressions), window functions or aggregations are four jobs that one skill in Anthropic's Data Analyst plugin is described as serving. To support them, it collects performance tips, string functions and date/time syntax dialect by dialect: Amazon Redshift, BigQuery, Snowflake, PostgreSQL (Aurora, RDS, Supabase and Neon included) and others. That skill is sql-queries, in anthropics/knowledge-work-plugins.